**`413` size ceilings and `409` conflicts**

`413` means that a request body sent to the Claude Enterprise Plugins API is over its size limit, which is 200 MB for an upload and 32 MB for marketplace validation. `409` signals one of three conflicts: a name is taken, a version's `content_scan` field reads `processing` (its scan has not finished), or a conflicting upload is in progress.